**The `--settings` flag in Claude Code**

`--settings` passes settings to a Claude Code session as JSON, either inline or as a path to a file. Claude Code applies those values above your user, project and local settings files, and below managed settings, which are the ones an organization deploys. The flag has limits: it can't set `Managed` or `Global config` keys, and it can't set some user settings keys, such as `prependPlugins`. An inline use looks like this:

```bash
claude --settings '{"model": "claude-opus-5-5"}'
```